**What does the sample KMS key policy for CMEK on Claude Platform on AWS actually grant, and to whom?**

The sample policy for customer-managed encryption keys (CMEK) has three `Allow` statements:

| Sid | Principal | Actions |
| --- | --- | --- |
| `AccountRootAdmin` | `arn:aws:iam::<AWS_ACCOUNT_ID>:root` | `kms:*` |
| `AllowClaudePlatformOnAWSCrypto` | `aws-external-anthropic.amazonaws.com` | `kms:Encrypt`, `kms:Decrypt`, `kms:GenerateDataKey` |
| `AllowClaudePlatformOnAWSDescribe` | `aws-external-anthropic.amazonaws.com` | `kms:DescribeKey` |

Only your account root gets `kms:*`. The AWS service principal gets four actions: three cryptographic ones in one statement and `kms:DescribeKey` in its own statement. Both service principal statements also carry conditions, including `aws:SourceArn`. Replace `<AWS_ACCOUNT_ID>` with the ID of the AWS account that hosts your organization.